**The `usage` object and prompt caching**

The `usage` object on a Claude API response reports token counts, and the Claude Cookbook prompt caching tutorial (August 14, 2024) used it to monitor caching. `cache_read_input_tokens` counts tokens read from the cache, and `cache_creation_input_tokens` counts tokens written to it. `input_tokens` and `output_tokens` cover regular input and output. With the Anthropic Python SDK, the two cache fields were fetched through `getattr` with a fallback value:

```python
input_tokens = response.usage.input_tokens
output_tokens = response.usage.output_tokens
input_tokens_cache_read = getattr(response.usage, "cache_read_input_tokens", "---")
input_tokens_cache_create = getattr(response.usage, "cache_creation_input_tokens", "---")
```